A platform engineer keeps a hand-written list of tools to forbid on a vendor's MCP server, and she has to extend it whenever the vendor ships something new. She would rather name only what is approved.

Claude Desktop on 3P (third-party) supports this deny-by-default posture through `toolPolicy`, the per-tool approval setting on a `managedMcpServers` entry. She blocks the wildcard and adds an exact `"allow"` for each approved tool (names below are examples):

```json
"toolPolicy": {
  "*": "blocked",
  "search_tickets": "allow",
  "get_ticket": "allow"
}
```

The posture is supported in Code sessions too, though in local Code sessions and those on an SSH host, an allowed tool can still prompt for approval. It doesn't work on a marketplace plugin's own server: there the wildcard `"blocked"` outranks an exact `"allow"`, so the approved tools would be blocked as well.